Charging a shopper and placing an order are outside what either interface, shopping or merchant, of the reference agents in anthropics/commerce-agents can do. After a purchase the agents offer care through reads only, with no tool for cancelling or refunding. Completing a purchase falls to the host; the agent's part is to render the cart through `checkout`, backed by `enrich_checkout` in `shopping_agent/enrichment.py`.